After middleware finishes, the Anthropic PHP SDK needs to decode the body of the Claude API response. For streaming responses, leave the body unread, because a stream of that kind cannot be rewound. For other responses, a middleware may read the content as long as it restores something decodable: either rewind the body, or supply a fresh one by returning `$response->withBody(...)`.